**What kind of decision should I bring to the decision-model exercise?**

*I'm on lesson 19 of AI Fluency for Scientists and about to ask Claude for a weighted table of options. Can I make up a practice scenario, or list ten candidates to be thorough?*

Neither fits the exercise. This lesson of the Claude Academy course, which is in beta, asks for a real decision that you face in your work right now, with two to four options. Suggested examples are which instrument to buy, which method to use, or which journal to submit to. One more condition applies: the decision must be one that your sharing rules allow you to discuss, meaning the rules you set for what data you are comfortable giving an AI.